Break reminders and quiet hours, Claude's two optional controls for setting boundaries on time spent in the app, are in beta. They are offered on four plans: Free, Pro, Max, and Ultra. A break reminder nudges the user after a set amount of daily time with Claude, while quiet hours add light friction during windows set aside for something else.